An operations manager once found a message marked "ASAP" hours after it arrived, buried under routine mail. He wants an immediate, prominent alert for such subjects, however they are capitalized.

An `email_received` listener in the email-agent demo (Anthropic's claude-agent-sdk-demos repository) covers this. A listener is an event-driven TypeScript script; with this event it is triggered when a new email arrives, and its handler receives the `Email` object and the `ListenerContext`, which supplies actions such as `notify`. The demo's urgent watcher example does what he needs:

```typescript
export const config: ListenerConfig = {
  id: "urgent_watcher",
  name: "Urgent Email Watcher",
  enabled: true,
  event: "email_received"
};

export async function handler(email: Email, context: ListenerContext): Promise<void> {
  const subject = email.subject.toLowerCase();
  if (!subject.includes("urgent") && !subject.includes("asap")) return;

  await context.notify(`Urgent email: ${email.subject}`, { priority: "high" });
}
```

Lowercasing the subject first lets "ASAP" and "Urgent" match.